# Incident review: the computer use agent that quit after a shell command

**Summary.** A Python agent built on Claude's computer use tool reported tasks as finished while work remained. The failures began once the bash tool was declared beside the toolset:

```python
TOOLS = [
    {"type": "computer_toolset_20260801"},
    {"type": "bash_20250124", "name": "bash"},
]
```

**Code involved.** The team had copied Anthropic's simplified agent loop, the cycle that runs Claude's tool requests and returns the results. After each API call, its body reads:

```python
messages.append({"role": "assistant", "content": response.content})

tool_results = process_tool_calls(response)
if not tool_results:
    return messages

messages.append({"role": "user", "content": tool_results})
```

The first line stores Claude's turn. The helper then runs the requested actions in order, and the last line sends every result back in one user message.

**Cause.** The sample is written for a `tools` array that declares only the computer use toolset, and `process_tool_calls` answers only computer use member calls. When a turn contained nothing but a bash `tool_use` block, the helper answered no call, and the loop took that as task completion.

A correct loop ends for one of two reasons: Claude responds without requesting any tool, which means the task is complete, or the iteration limit is reached. In this incident Claude had requested a tool, but the empty `tool_results` sent the loop through the completion exit.

**Fix.** The application now dispatches bash `tool_use` blocks in the same pass as the computer calls, so each block gets a `tool_result`. The text editor tool, or any other declared tool, needs the same handling.

**Rejected proposal.** One engineer suggested removing the iteration limit as well. The limit played no part in the failure, and it stayed, because it guards against an endless loop that could produce unexpected API costs.